**Do I have to learn the tool names to use the ZoomInfo plugin in Claude, or can I just type what I want?**

Typing what you want is how it is meant to work. With the ZoomInfo plugin, you describe the go-to-market outcome and Claude selects the best-fitting skill and tools. The plugin's listing in the Claude marketplace offers sample prompts, including these three:

- "Build a list of VPs of Engineering at Series B startups in NYC with 50-200 employees."
- "Find companies like Snowflake and rank the best-fit accounts."
- "Size the TAM for mid-market fintech in North America."

TAM in the last prompt means total addressable market. Each prompt states a result in plain language and names no tool.